A developer who holds a Claude Files API file ID and wants that file's name and size can ask for the metadata of just that file. The answer carries the name in `filename` and the byte count in `size_bytes`. In TypeScript, using Anthropic's SDK from 0.119.0 onward (the API is out of beta), the lookup is `client.files.retrieveMetadata`.

```typescript
const meta = await client.files.retrieveMetadata("file_011CNha8iCJcU1wXNR6q4V8w");
console.log(`${meta.filename} is ${meta.size_bytes} bytes`);
```